A platform engineer at a publishing house wanted a dashboard tile showing what colleagues had most recently set up in Claude Tag. His first draft fetched everything and then sorted it by date in his own code.

That sorting step was unnecessary. The Claude API's beta List Bundles endpoint, `GET /v1/organizations/claude_tag/bundles`, already returns the organization's Bundles newest first, ordered by `created_at`. The first item on the first page is the most recently created Bundle among those listed. The order follows creation time, even though each Bundle in the example response also carries an `updated_at` timestamp.

He also had to caption the tile carefully. A Bundle that Claude Tag manages for itself is left out of this list, so his count covers only the Bundles that the endpoint lists and excludes any that Claude Tag manages on its own.